Not every file in a skill folder is mandatory. In the partner-built Zoom plugin for Claude, the OAuth runbook (`skills/oauth/RUNBOOK.md`) calls itself an operational convention that is recommended rather than a file a skill must have. The file it names as the standard entrypoint for an agent skill, and as the convention for navigating larger skill documentation, is `SKILL.md`.